**How to generate more than 128K tokens with Claude Sonnet 5.5**

A synchronous Messages API call to Claude Sonnet 5.5 is limited to 128K output tokens. Longer outputs are possible through a beta feature of the Message Batches API.

1. **Move the job to the Message Batches API.** The higher limit is a batch feature, and the synchronous limit remains 128K.
2. **Add the beta header** `output-300k-2026-03-24`. With it, a batch request can produce up to 300k output tokens.
3. **Confirm that the model supports the header.** The supported models are Claude Sonnet 5.5, Claude Sonnet 5, Claude Sonnet 4.6, Claude Haiku 5.5, Claude Opus 5.5, Claude Opus 5, Claude Opus 4.8, Claude Opus 4.7 and Claude Opus 4.6.
4. **Size the input.** Claude Sonnet 5.5 takes text and images into a 1M-token context window and returns text. For the current tokenizer, introduced with Claude Opus 4.7, 1M tokens is about 555k words or 2.5M Unicode characters. The older figure of about 750k words holds only for models before Claude Opus 4.7.
5. **Estimate the cost.** Base prices for Claude Sonnet 5.5 are $2 per million input tokens and $10 per million output tokens, and the Batch API halves both. A full 300k-token output therefore costs 0.3 × $5 = $1.50, plus input.
6. **Ask the platform for limits when code depends on them.** The Models API lets a program query the limits and capabilities of Claude Sonnet 5.5.